A brainstorming tool for ad agencies has a Stop button, but pressing it only hides Claude's output while the server keeps reading the streamed response. The developer wants the button to end the stream itself.

The Anthropic TypeScript SDK offers two ways to cancel a stream. One is to `break` out of the `for await` loop that reads the events:

```typescript
const client = new Anthropic();
let stopPressed = false; // the app's Stop handler sets this to true

const stream = await client.messages.create({
  max_tokens: 1024,
  messages: [{ role: "user", content: "Suggest slogans for a bike shop." }],
  model: "claude-opus-5-6",
  stream: true
});
for await (const messageStreamEvent of stream) {
  if (stopPressed) break;
  console.log(messageStreamEvent.type);
}
```

The other is to call `stream.controller.abort()`. With that method, the Stop handler makes the call directly on the stream object, and the app needs no flag for the loop to check.